`tool_library.py`, the Python shared tool library in Anthropic's agent-sdk-workshop, is organized by tool category. Each category is one block: first the functions marked with the Agent SDK's `@tool` decorator, then a `create_sdk_mcp_server()` call that collects them into a server. Every category also has an entry in `TOOL_CATALOG`, a dict at the bottom of the file.

```python
notifications_server = create_sdk_mcp_server(
    name="notifications", version="1.0.0",
    tools=[send_slack_message],
)

TOOL_CATALOG = {
    ...
    "notifications": (
        notifications_server,
        ["mcp__notifications__send_slack_message"],
    ),
}
```